Of all the workloads in a genealogy site's AWS account, only the one that transcribes old letters should call Claude. It runs as the IAM role `letter-reader`, and the developer needs to know what in the identity token singles it out.

A federation rule in Workload Identity Federation matches two things in an AWS STS token. The first is the audience that was passed to `GetWebIdentityToken`, which is `https://api.anthropic.com`. The second is the `sub` claim, which holds the calling role's ARN in the form `arn:aws:iam::<account>:role/<role-name>`. Both go in the rule's `match` object:

```json
"match": {
  "subject_prefix": "arn:aws:iam::123456789012:role/letter-reader",
  "audience": "https://api.anthropic.com"
}
```

The audience in the rule and the audience in the STS call are the same string. The role ARN should be the exact one.